**Two of our services call Claude Opus 4.8 and Claude Fable 5.1, and a third calls Claude Haiku 5.5. One medication dosing prompt for all three?**

You need two. The medication dosing block, the `<medical_guidance>` system prompt snippet that has Claude take a child's over-the-counter dose from the product's label, varies by model.

A single block is shared by Claude Fable 5.1, Claude Fable 5, Claude Opus 5.5, Claude Opus 5, Claude Opus 4.8, Claude Opus 4.7, Claude Opus 4.6, Claude Sonnet 5.5 and Claude Sonnet 5, so your first two services can use the same text. Claude Haiku 5.5 has a block of its own, as do Claude Sonnet 5.6, Claude Sonnet 4.6 and Claude Haiku 4.5. Copy each one exactly as written.